The stop `schema_enforcement_failed` needs explicit handling in the harness of a Claude API eval whenever the application under test does not recover from it. In that situation the attempt is a graded outcome, recorded under its own metric in the same way that refusals are. Whatever partial output came with the stop must never be given a pass.